**I'm new to OpenSSL. I deleted our MCP tunnel's old CA on Docker Compose and reran setup. How can I tell whether the new files belong together?**

Verify one against the other. In a Claude Enterprise MCP tunnel where you supplied no certificate, the setup component writes its certificate authority (CA) and the proxy's server certificate to `data/`. From the deployment directory, on the first host if you added others, run this with OpenSSL 3:

```bash
sudo openssl verify -no-CApath -no-CAstore -CAfile data/ca.crt data/tls.crt
```

The command checks that the stored CA, `data/ca.crt`, signed the stored server certificate, `data/tls.crt`. An `OK` means you can carry on with the replacement. Any other output means stop there and leave every certificate unrevoked.